PR Steward is an agent from Anthropic that works on a team's open GitHub pull requests. It pushes commits that address review feedback, and it attempts to fix failing checks and resolve merge conflicts. With PR Steward turned on, a developer can open a pull request and begin the next change while the agent handles the checks, conflicts, and review comments that follow. The feature is in public beta on Claude's Team and Enterprise plans.